A finance partner at a software company hears that the engineers want to stop paying for hosting by usage and sign a fixed agreement instead. She asks where the money could come from and how quickly such a deal has closed elsewhere.

CodeRabbit made that move with Vercel through Claude Marketplace, which lets companies put part of an Anthropic commitment toward partner tools. It went from a pay-as-you-go Vercel plan to a committed one and funded the upgrade from its recently expanded Anthropic commitment. With the budget already approved, the deal closed within a week.

"The value for us is flexibility," said Blair Pierson, Head of Global Partnerships at CodeRabbit, who added that CodeRabbit can deliver the same value to its own customers directly on Claude Marketplace. Anthropic's September 23, 2026 article listed this use of a commitment as in limited preview.